Composer, Vapi's Claude-powered AI agent for building and configuring voice agents, runs on more than 10 skills and a catalog of 100+ tools that reaches beyond agent setup. Claude does not load every tool definition upfront. It reaches the catalog through tool search, so only the tools relevant to the current turn of the conversation flow into context.